**Decision guide: plotting one day from a pulse day record**

Anthropic's claude-for-manufacturing plugin keeps a pulse day record for each site and production day in the Operations Command Center dashboard's own database. The record's contract sets out what a reader, such as the trend panel, does with imperfect data. These questions cover four of its rules.

**1. Do two records share one `record_key`?** The key has the form `<site>_<YYYY-MM-DD>`, such as `Fairview_2026-08-31`. According to the contract, a duplicate cannot happen, since the write is a `set` by key. Should a reader ever find two anyway, it reports both and uses neither.

**2. Is `data_complete` false?** The day is then only partly visible. Each null metric becomes a gap, and each non-null metric is plotted with a partial marking. The day stays out of week-over-week averages, and every average states the number of days behind it.

**3. Is a particular metric null?** The chart gets a gap and the table gets a blank, labelled *not computed* and accompanied by the reason recorded in the `gaps` list. Substituting 0 is not allowed, and neither is substituting 1.0.

**4. Does `planned_qty` or `actual_qty` hold two units?** A value such as `{each: 2030, box12: 520}` becomes two series, or one series per unit. Quantities are never summed across units.

The contract gives its reason for treating incomplete days as gaps: a reader that plots such a day as a low one has turned "we could not see it" into "it was bad."